Viktor looks after his retired father's Android tablet. The crossword-streak counter that Claude built for its home screen has stopped working and says "Update Android System WebView." Viktor keeps asking Claude in the chat to repair it, with no result.

The fix is in Google Play. The counter is a widget made with Claude for Android, in beta on the Pro, Max, and Ultra plans. These widgets need the latest version of the Claude app on Android 12 or later, plus Android System WebView 140 or later. When a widget shows "Update Android System WebView," Viktor should update Android System WebView in Google Play. The notice "Update the Claude app" is handled the same way: he updates the Claude app in Google Play.